Mei maintains her software team's plugins in a GitHub repository that syncs into their Claude Enterprise organization. A recent commit broke the release-notes plugin, and she can't find any way in the settings to step back to the earlier build.

Reverting isn't available for a plugin synced from a repository, on Team or Enterprise plans, so the correction happens at the origin. Mei fixes the plugin in the repository and pushes to the default branch. Then she, or someone whose role manages the organization's plugins, goes to **Marketplaces** in Claude's **Organization settings**. A marketplace is a repository or catalog that the organization's plugins come from. There she opens the marketplace that holds the plugin and selects **Re-sync**. If the button shows **Check for updates** instead, she selects that.